**Can I pull 5,000 files in a single list call on the Claude Files API? Also, which end of the list holds my latest upload?**

A single request can't return that many. The `limit` parameter sets the page size of the Claude Files API list endpoint, and its maximum is 1,000. Leave `limit` out and each request returns up to 20 files. At the largest page size, 5,000 files take five requests, each one after the first passing the previous response's `next_page` cursor as `page`.

Your latest upload is at the start, because files are ordered newest first. If recent uploads are all you need, the default first page of 20 may already contain them.